You can keep a person in charge of every bash command while the server decides about all other agent tools and a GitHub MCP server's tools. Claude Managed Agents (beta) supports this mix in a single agent: `auto` goes in each toolset's `default_config`, and `always_ask` goes in a `configs` item for `bash`. Pass this Python list as `tools` to `client.beta.agents.create(...)`, along with an `mcp_servers` entry whose `name` is `github`:

```python
tools = [
    {
        "type": "mcp_toolset",
        "mcp_server_name": "github",
        "default_config": {"permission_policy": {"type": "auto"}},
    },
    {
        "type": "agent_toolset_20260401",
        "default_config": {"permission_policy": {"type": "auto"}},
        "configs": [
            {"name": "bash", "permission_policy": {"type": "always_ask"}},
        ],
    },
]
```